Agent Skills, Anthropic's folders of instructions, scripts, and reference files for agents, are simple on purpose. Anthropic calls files "a universal primitive" that works with what people already have: a skill can be versioned with Git, stored in Google Drive, and shared with a team. This simplicity means skill creation isn't limited to engineers. In January 2026, Anthropic reported that product managers, analysts, and domain experts were already building skills to codify their workflows.